Diego, a sales coordinator, watched a colleague in marketing use Cowork and tried it himself. On his screen it is greyed out, with the message "Contact your admin to request access to this feature." He suspects that something is broken on his laptop.

His company uses role-based permissions on Claude Enterprise, and this is the restricted state working as designed. A member whose role is set to "Custom" gets features from the custom roles assigned to their groups, and none of Diego's roles grants Cowork. The fix is what the message says: he asks an admin, who can add him to a group whose custom role includes the feature.

Administrators can use the same message as a test. After migration, they log in as, or ask, a member who shouldn't have Cowork and confirm that it appears greyed out with that text.